An exact comparison against Zoom Marketplace is the fix when the Zoom Meeting SDK for Web refuses an SDK Key. The key may contain a typo, it may belong to another type of app, or it may not be activated. The partner-built Zoom plugin in the anthropics/knowledge-work-plugins repository lists those three possibilities in its troubleshooting guide. Although the rejected credential is the SDK Key, the message reads "API Key is invalid", and its code is Error 3704.